An attorney reads a review memo for a brand-new supplier and finds no reference to past assessments. She can't tell whether there were none or whether nobody looked. The dpa-review skill in Anthropic's privacy-legal plugin (anthropics/claude-for-legal) is written to remove that doubt. Before reviewing a Data Processing Agreement, Claude scans the outputs folder for prior work on the counterparty or processing activity. If nothing turns up, as with a new counterparty or new activity, the skill tells Claude to say so explicitly in the review, with wording such as "No prior triage or PIA on this counterparty in outputs folder". A PIA is a privacy impact assessment. The stated purpose of that line is to let the reviewing attorney know the check ran.